**Design note: approval and isolation changes in Claude Code 2.1.251**

Four changes in Claude Code 2.1.251 (August 28, 2026) either added a check before something took effect or closed a route around one.

*Server-managed settings that affect the sandbox.* Server-managed settings are those Claude Code fetches rather than reads from a user's own files. Four kinds began to need approval before they applied: settings that terminate sandbox TLS, settings that route sandbox traffic through your own proxy, settings that inject credentials, and settings that weaken sandbox isolation. The managed settings approval dialog was also shortened to list only what had changed since the user's last approval.

*Custom request headers.* `ANTHROPIC_CUSTOM_HEADERS` needed approval under two conditions together. The value had to come from managed or project settings, and it had to set a credential, org/tenant, routing, or API-behavior header, for example `Authorization` or `Host`.

*Output of sandboxed commands.* Claude Code keeps Bash command output in files and reads it back. The release reworked how those files were created and read when the command ran in the sandbox, with the result that a sandboxed command had no way to redirect or replace them.

*Browser actions.* Claude in Chrome began sending every browser action through Claude Code's permission checks. Sessions with telemetry disabled had been the exception, since they used the Chrome extension's own prompts, and 2.1.251 brought them under the same checks.

The first two changes concerned settings, while the last two concerned actions taken during a session.